Lift closures change by the hour, so a ski resort trip assistant pastes a one-line conditions update into its base instructions. After that feature shipped, long chats became much more expensive.

Placement is the problem. With prompt caching on the Claude Messages API, a request can read an already cached prefix instead of writing it again. Anthropic measured placements on October 20, 2026, on Claude Fable 5.1, Claude Opus 5.5, Claude Sonnet 5.5, and Claude Haiku 5.5 (5-minute cache, adaptive thinking, no tools). With 25 tokens added at the front or the end of the system prompt, the request read nothing and wrote all 101,000 tokens. Sent as a mid-conversation system message, or at the end of the newest user turn, 25 tokens left all 101,000 readable, and only the new text was written.

The conditions line belongs in one of those last two spots.